**Can automatic caching last longer than five minutes?**

*Our users often step away for twenty minutes mid-conversation. I like Claude's single-field caching, but is it stuck with the short lifetime?*

Five minutes is only the default TTL (time to live) for automatic prompt caching, the mode enabled by a top-level `cache_control` field. For a 1-hour TTL, add `ttl` to that same field in the Messages API request:

```json
{ "cache_control": { "type": "ephemeral", "ttl": "1h" } }
```

The longer lifetime raises the write price to 2 times the base input token price, against 1.25 times for 5-minute writes. With Claude Opus 5.6 that means $8 rather than $5 per million tokens written. Amazon Bedrock (`bedrock-runtime`) doesn't accept top-level `cache_control`, whatever the TTL.